**Posting agent notifications to a Slack channel**

*How do I get Claude Agent SDK notifications into Slack? Python.*

Create a Slack incoming webhook URL first, by adding an app to your Slack workspace and enabling incoming webhooks. Then have a `Notification` hook, which receives the agent's system notifications, POST JSON with a `text` field to that URL:

```python
import asyncio
import json
import urllib.request


def _send_slack_notification(message):
    data = json.dumps({"text": f"Agent status: {message}"}).encode()
    req = urllib.request.Request(
        "https://hooks.slack.com/services/YOUR/WEBHOOK/URL",
        data=data,
        headers={"Content-Type": "application/json"},
        method="POST",
    )
    urllib.request.urlopen(req)


async def notification_handler(input_data, tool_use_id, context):
    try:
        await asyncio.to_thread(_send_slack_notification, input_data.get("message", ""))
    except Exception as e:
        print(f"Failed to send notification: {e}")
    return {}
```

Swap in your own URL, and register the handler in `ClaudeAgentOptions` with `hooks={"Notification": [HookMatcher(hooks=[notification_handler])]}`. Each notification's `message` then appears, prefixed with `Agent status:`, in the channel that the webhook targets.